**A note to a new teammate about three `ant auth` commands**

Welcome. You asked how we send hand-written requests to the Claude API from a terminal. We use the `ant` CLI, the API's command-line tool, and three of its commands cover the job.

`ant auth login` signs you in. What you get from it for HTTP purposes is an access token, which is a different kind of credential from an API key.

`ant auth print-credentials --access-token` writes that token out so that `curl` or another HTTP client can use it. It prints the token for whichever profile is active. You rarely need to look at the output, because the shell can insert it directly into the request:

```bash
-H "Authorization: Bearer $(ant auth print-credentials --access-token)"
```

Keep the double quotes, since they let the shell run the `$(...)` substitution. The result is a bearer token, meaning the token preceded by the word `Bearer`, in the `Authorization` header.

You may come across snippets that authenticate with `x-api-key` instead. They are written for API keys. To choose a header, ask what credential you hold: with an API key the answer is `x-api-key`, and with an access token from `ant auth login` the answer is `Authorization: Bearer`.

`ant auth status` answers the question "where am I logged in?" by showing the organization and the workspace. Run it whenever you are unsure, and read any warning that it gives about an environment variable overriding your login.